# Reference: what survives when Anthropic's access to an EFS bucket is removed

Anthropic reaches a customer-owned Amazon S3 bucket used with Enterprise Frontier Safeguards (EFS, in beta) through that bucket's IAM roles. Access ends when you remove those roles, using whichever tool created them. This comes last when you stop using a bucket. It waits until the delete of the storage destination (the bucket's entry under **Storage destinations** in the Claude Console) has finished, or until your Anthropic account team tells you to go ahead.

**Data**

* Sealed Safety Data remains in the bucket after access is removed, until you delete it.
* Transcripts and Safety Cases already in the bucket remain until its lifecycle rules expire them.

**Infrastructure, by tool**

* *CloudFormation.* You delete the bucket's stack, and the bucket and its key are kept. The deploy command shows the stack's name: `anthropic-storage-<RoleDigest>`, or `anthropic-storage-<organization ID>` when the setup has fixed role names.
* *Terraform.* You run the removal command found in the header of the bucket's Terraform file, from the folder that holds the file, with the region and values used at setup. Only the roles and their policies go, so the data is kept. Warnings about `-target` are expected. Type `yes` only after confirming that each resource in the plan is an `aws_iam_role` or an `aws_iam_role_policy`.
* *Your own tooling.* You delete that bucket's IAM roles yourself.

**Getting access back**

With Terraform, a later apply creates the roles again. With CloudFormation, redeploying the template doesn't restore Anthropic's access, so contact your account team before you select that bucket for a workspace again.